**The route points at `http://docs-mcp.example.corp:8080`. Is that the hostname to put on the server certificate I'm issuing for a Claude Enterprise MCP tunnel?**

No. Under **Your own server certificate**, the names come from the tunnel domain, which appears on the tunnel's page in claude.ai. The internal URL is only where the route leads. Name one of these:

* The wildcard `*.<your-tunnel-domain>`
* Each route's hostname

Take this excerpt from `values.yaml`:

```yaml
tunnel:
  domain: abc123.tunnel.anthropic.com
gateway:
  config:
    routes:
      docs: http://docs-mcp.example.corp:8080
```

The hostname for the `docs` route is `docs.abc123.tunnel.anthropic.com`, and the wildcard form is `*.abc123.tunnel.anthropic.com`. If you skip the wildcard, the certificate names the hostname of every route. Issue it directly from the CA dedicated to the tunnel.